Before deploying the Claude Desktop macOS `.pkg` over an earlier install, an administrator of a third-party (3P) deployment needs to know which version the download link is serving. The link answers with a redirect, and that response holds the version. Request `https://claude.ai/api/desktop/darwin/universal/pkg/latest/redirect` with `GET`, leave the redirect unfollowed, and look for the version number in the response's `Location` header.